**Q: Why doesn't the Daytona quickstart just pass the environment key into the sandbox? That seems simpler.**

The agent could read it. In the Daytona demo of anthropics/claude-quickstarts, the agent in the sandbox runs arbitrary bash, so whatever the sandbox holds is visible to the agent. For that reason the environment key, the credential used to poll the self-hosted environment's work queue, stays by default on the host that runs `daytona_webhook.py`.

What the sandbox receives is the work item's per-session `secret` and nothing else. The sessions token inside that secret is scoped to the one session. If it leaks, it cannot be used to claim another session's work.